Every two months a pet supply shop orders exactly sixty days of dog food, and every cycle the shelves go empty shortly before the next delivery. The manager wants to know what keeps going wrong.

The gap is the lead time, the days between placing an order and receiving it. In Anthropic's small-business plugin, the inventory-planner skill sets its reorder target at 60 days of selling plus the lead time:

```
target = (60 + lead_time_days) × sizing_velocity
```

Here `sizing_velocity` is the 28-day sales rate, units sold in the last 28 days divided by 28. The extra days are there because stock has to last from the day it lands until the next order lands. A flat 60-day order runs short by the length of the lead time on every single cycle. With a 3-day lead time, the target covers 63 days.